Grace, a network engineer, sends the company's Amazon Bedrock traffic through VPC endpoints. She has heard that a custom address in `inferenceBedrockBaseUrl` can hide Claude Desktop's `/resume`, the command that continues a Claude Code session saved on a Linux or macOS SSH host, and she worries her setup is affected.

`/resume` needs the device to send requests straight to Amazon Bedrock, and some VPC endpoints meet that condition. One for `bedrock-runtime` counts. With Claude Desktop 7.37095.0 or later, one for `bedrock-runtime-fips` or `bedrock-mantle` counts too. Resuming itself starts at Claude Desktop 6.28899.6, so teams on the `bedrock-mantle` or `bedrock-runtime-fips` endpoint need the newer release. Grace also confirms that `inferenceProvider` is `bedrock` or `mantle`, and that the address isn't a proxy or gateway, which would hide the command.